A bioinformatician has noticed that the AI helps only while he sits at the keyboard. As soon as he leaves for a meeting, progress stops, because every step waits on his next message.

AI Fluency for Scientists (beta), a Claude Academy course, names the cause: in a chat, you direct every step, so the AI saves you time only while you are there. Its section "Learn to work agentically" teaches the alternative, which is handing over a whole workflow. It also covers how to know whether the result can be trusted.

Someone who finishes that part of the course comes away with two things. One is a tested skill that does part of the work the way the learner would do it. The other is an agent that reports on the learner's field every week.